A buyer asks how many fasteners are on hand. One file counts them singly and another counts them in a unit labelled `box12`, and he would like one number.

The data-consolidate skill in the Claude for Manufacturing plugin tells Claude not to give him one. It has Claude detect unit-of-measure columns and treat a conflict, such as each versus box of twelve or inches versus millimetres, as an integrity flag on the row, carried on the dataset and named in the report. Claude refuses a single total for that key, reports each quantity in its own unit and computes no conversion. An answer like "about 6,200 each if box12 means twelve" is ruled out, as is any speculative factor. In the skill's words, "A total computed across two units is not a total." What a `box12` holds is a fact the plant supplies and is not inferred.